**Worked example: adding up list cost against a $25.00 Managed Agents budget**

A research task runs as a multiagent Claude Managed Agents session with two threads served by different models. Its session budget is `"max_list_cost": {"amount": "2500", "currency": "USD"}`, which is 2,500 cents. The budget is compared with list cost, the session's consumption at public list rates. The token totals below are illustrative.

| Component | Rate | Usage | List cost |
|---|---|---|---|
| Web searches | $10 per 1,000 | 200 searches | $2.00 |
| Running time | $0.08/hour | 5 hours | $0.40 |
| First thread's tokens | its served model's list price | varies | $14.00 |
| Second thread's tokens | its served model's list price | varies | $8.597 |

The exact total is $24.997. Both threads count toward the one shared budget, neither has a cap of its own, and each will pause independently.

The session's reported `list_cost` is rounded to the nearest cent, so it corresponds to $25.00. Enforcement uses the exact $24.997, which is below the cap, so the session has not paused. Rounding can shift the reported value by up to half a cent either way. A client should wait for `stop_reason: budget_reached`, or the 400 on `user.message`, before concluding that the cap was hit.

If this session uses async tools, scripts and calls that are still open when the cap is reached can continue, pushing the cost further beyond $25.00.

A negotiated discount does not change when the pause happens. The session reaches its cap when the list-price total does, although the billed spend may be lower.